AI Fluency for Students, a Claude Academy course, holds that a person's humanity remains uniquely valuable and irreplaceable. By humanity it means that person's specific talents, experiences and perspectives. The key takeaways of Lesson 5, "Being the human in the loop," name three more qualities that remain irreplaceable: human insight, judgment and care. The lesson's video concludes on this point about human value.